`workspace_billing` is a workspace role that service accounts in the Claude API cannot hold. It still appears in the list of `WorkspaceRole` values for the `workspace_role` field of the `ServiceAccountWorkspaceMember` object, the response returned by the Add Workspace To Service Account endpoint. Being listed in that response type does not make the role available to a service account.